**Q: `poll_status` is null on my Anthropic federation issuer. That must mean it's archived or broken, yes?**

A null value does not show either. On the `anthropic_federation_issuer` resource of the Anthropic Terraform provider, the read-only `poll_status` attribute gives the live state of Anthropic's polling of the issuer's JWKS (JSON Web Key Set, its signing keys). It is populated on both single-issuer retrieval and list responses, and that includes archived issuers.

Null is typical in three situations: the issuer uses inline keys, which involve no polling; the poll status is temporarily unavailable; or polling has not started yet. Archiving is recorded in a different read-only attribute, `archived_at`.